Task 4 (Chart Generation) of the initiating-coverage skill in `anthropics/financial-services` gives a formula and a model tab for three of its charts. chart_10 Gross Margin is Gross Profit / Revenue, and chart_11 EBITDA Margin is EBITDA / Revenue, where EBITDA means earnings before interest, taxes, depreciation and amortization. Both use the Income Statement tab of the Task 2 financial model. chart_12 Free Cash Flow is CFO (cash flow from operations) minus CapEx (capital expenditures), taken from the Cash Flow Statement tab.